**Q: A colleague wrote `yes` for a boolean in a skill's frontmatter. Doesn't Claude Code require `true` or `false`?**

Not from version 2.1.218 onward. Claude Code 2.1.218, released July 22, 2026, widened the accepted values for booleans in skill and plugin frontmatter. Alongside `true` and `false`, it accepted `yes`, `no`, `on`, `off`, `1` and `0`. Matching is case-insensitive, so `Yes` and `YES` count the same as `yes`. Your colleague's value is valid on 2.1.218 or later, and frontmatter that already uses `true` or `false` needs no change.